**Runbook: suspected session compromise in a Claude Code self-hosted environment**

Scope: Claude Code self-hosted environments, in public beta on Team and Enterprise plans, where runners inside your network execute cloud sessions.

**What is at risk.** The environment secret can register runners and pick up any session queued on the environment. On a fixed fleet, assume every session can read the environment-secret file, and rotate the secret after any suspected compromise. Deployments that use on-demand runners, started on a different host from the orchestrator that launches them, keep the secret on the orchestrator host.

**Step 1: revoke the suspect session.** Open the **Activity** tab, open the session's menu, and select **Revoke token**. Do this before you stop the session's runner and before anyone revokes the secret. After this action, no runner can resume the session.

**Step 2: replace the secret.** This needs an Owner. From the environment's **Configuration** tab, the Owner creates a new secret and revokes the old one. Roll out the new secret afterwards.

**Expected impact of step 2.** Anthropic refuses every orchestrator and runner that uses the old secret, and that includes on-demand runners from the old secret's work orders. Your runners exit, and the sessions they were running are interrupted.

**Check for leftover processes.** Stopping a session doesn't end everything it started. A process that outlived its shell command, such as a daemonized service, receives no signal from the runner when the session stops. Confirm that the suspect session's container or VM has been destroyed, since destroying it is what ends such a process.